**Can I name a Claude API workspace after a patient, or put case details in a support ticket, since our org has the HIPAA BAA?**

Keep patient details out of both. Anthropic's HIPAA Business Associate Agreement (BAA) treats certain fields as not expected to hold protected health information (PHI): workspace names, support tickets, billing data, and user information, meaning name, email, and phone number. On the Claude API, PHI typically appears instead in message content, attached files such as images and PDFs, and the file names or metadata associated with that content. Give the workspace a neutral name, and describe your support issue without identifying health information.